Two complaints reach the operator of a quiz generator for trivia nights. Some jobs overshoot their spending limit by a wide margin, and others simply recruit more helper agents than the task deserves.

Both involve dynamic workflows (beta) on self-hosted Claude Managed Agents, where an agent's script starts many agents as a background workflow run. Each complaint has its own keys in the server's settings file.

- **Overshoot:** when a session hits its budget, every running agent finishes its current model request, so fewer simultaneous agents means a smaller overrun. Lower `workflows.max_live_threads_per_run`, which covers each new run, and `workflows.max_live_threads`, which covers all of a session's runs together.
- **Oversized runs:** lower `workflows.max_agents_per_run`, the number of agents that each new run can start. By default a run can start 1,000.

Editing the file is only half the job, because the operator must also apply the change.